An IT administrator, Grace, gets a question from an editor who plans to undo an earlier import: will the notes Claude keeps for each project survive? In Claude Desktop on third-party (3P), the answer depends on the version when the user clicks **Remove** under **Import history** in **Settings > Import & export**.

In Claude Desktop 20.24353.0 or later, **Remove** deletes a project's memory notes together with the project, so notes that aren't in the new export file are lost. A project in which the user started a session is kept.

In earlier versions, a session that the user started in such a project stays in the app but no longer belongs to a project. The deleted projects' memory notes remain on the computer without showing in the app, and Grace, as administrator, can restore them. **Remove** itself can't be undone.